**Q: komoot connector for Claude: which tools does it expose?**

Two tools are listed for the komoot connector in the Claude marketplace: `find_routes_by_location` and `find_highlights_by_location`. They match the two kinds of content that the connector gives Claude access to. The first name refers to routes, which for komoot means hiking, cycling, running and mountain biking routes from its community-verified route library. The second refers to highlights, meaning points of interest such as viewpoints, summits, waterfalls, cafés and mountain huts. Both names end in `_by_location`, in line with komoot's purpose of helping people discover outdoor routes and points of interest near any location.